A project on claude.ai groups related chats together with custom instructions, knowledge base content, and attached files or text documents. Claude Enterprise organizations can read its metadata, details, and attachments through the Compliance API endpoints List projects, Get project details, List project attachments, and Get project document content. Projects in the new projects experience, where Claude runs the work in remote sessions, are returned by those endpoints too, with attachments sorted by file path instead of `created_at`.